**Lifetime of the admin token in `ANTHROPIC_AUTH_TOKEN`**

`ant auth print-credentials --profile admin --access-token` prints the admin access token that a platform exports as `ANTHROPIC_AUTH_TOKEN` while it sets up Enterprise Frontier Safeguards (EFS, in beta) for Claude on Google Cloud. The token authenticates the Admin API calls that save buckets and keys, and it is short-lived. When one of those calls returns a 401 error, repeat the export:

```bash
export ANTHROPIC_AUTH_TOKEN=$(ant auth print-credentials \
  --profile admin --access-token)
```